A team that wants Claude to analyze conversions, compute metrics or build segments from its behavioral data, and then to retrieve the actual user sessions that support the results, can find a connector for this on the Claude marketplace. The connector works on the team's own Fullstory data and is named Fullstory. Its listing sums up the pairing of numbers and sessions with the phrase "Product analytics with receipts."